**Checking size before connecting a repository**

Rafael administers source control for an animation company. Years of committed textures and video clips have swollen the main repository to about 70 GB, while the studio's web services live in a second repository of 4 GB. He has been asked to get both watched for security vulnerabilities.

Claude Security is the capability in Claude that continuously scans codebases for vulnerabilities and suggests patches for human review. It is in beta for Enterprise plans, and it has a size limit: repositories over 50 GB are not supported. Rafael's 4 GB web services repository is well inside that limit and can be added to a project. The 70 GB repository exceeds it, so Claude Security doesn't support it. When planning coverage, he should compare each repository's size with the 50 GB figure first.